Gap-surfacer, a skill in Anthropic's claude-for-legal regulatory-legal plugin, gives Claude a specific procedure for gaps whose underlying rule has not been verified as in force. The gap is marked 🟡 "Review needed" and carries the note: "If this rule is in force as published, this would be overdue by [N] days. Verify rule status before escalating." It is routed to `watch`, the forward-looking category, instead of the overdue or due-soon buckets. The `watch` revisit cadence then forces a rule-status check before the item can return as a compliance gap.